**Copy user email addresses on the Users page**

**Copy user email addresses** is a button that Claude for Government release 2026.09.22.1 added to the Users page. Clicking it opens a page where organization owners and tenant admins can copy the email addresses of everyone in an organization who has not been deactivated. The addresses can be separated by commas or, for Outlook, by semicolons.